Late in the day, a supplier quality engineer writes up a rejected shipment and notices that the usual count of open cases is missing from the result. This is the fallback in the `ncr-writeup` skill of Claude for Manufacturing, used when the site's Quality Register, its list of nonconformance reports (NCRs), cannot be updated.

The skill has Claude show the Quality page in the conversation, along with the line "The Quality Register was not updated: [reason]." That page could not read the other rows, so it shows only the current NCR and says so. It never prints an open count that it could not compute, which explains the missing number. The engineer still sees this NCR's register row, because it appears in the reply's summary table, marked not stored.